Residents text a city's recycling helpline all day to ask which bin an item goes in. Behind each answer sits the same long sorting handbook, sent to Claude as instructions, and the developer would like it to stop being treated as new material every time.

Prompt caching on the Claude API has a pattern for a large system prompt that many requests share. Write `system` as a list of text blocks and add `cache_control` to the last one:

```json
"system": [
  {"type": "text", "text": "<large shared prompt>", "cache_control": {"type": "ephemeral"}}
]
```

The marker is a breakpoint: the prompt up to that position is cached, and later requests with identical bytes up to it can reuse it. The handbook fills that block, while each resident's question goes in `messages`, which renders afterward. The handbook text must stay byte-identical, since any edit in the prefix invalidates the cache for that breakpoint.